Claude Fable 5.2 and Claude Opus 5.6 have the same platform coverage for the computer use tool, which lets Claude control a desktop with screenshots, mouse and keyboard. Through the Messages API, both have available (non-beta) status on the Claude API, Claude Models on Google Cloud (Anthropic managed and Google managed), Microsoft Foundry (hosted on Anthropic), Amazon Bedrock (bedrock-runtime) and Claude Platform on AWS. The availability lists for Amazon Bedrock and Microsoft Foundry (hosted on Azure) include neither model.